**Q: Our whole stack lives on Azure. Can I call Claude through Azure, or do I have to go around it? And would I lose the big context window?**

You can reach Claude through Azure. The offering is called Claude in Microsoft Foundry, and it exposes Claude models through Azure-native endpoints and Azure-native authentication. There are two ways to send requests: use one of Anthropic's client SDKs, or make direct HTTP requests yourself, for example with cURL. The endpoints follow the pattern `https://{resource}.services.ai.azure.com/anthropic/v1/*`, where `{resource}` is the name of your Foundry resource. As for context size, features such as the 1M-token context window are available in Microsoft Foundry as well.